Financial, tax, legal and HR advice are four things a business owner should not expect from this tool, which is meant to assist with small business workflows. Every output calls for a review before use, by the owner and, where appropriate, by a qualified professional. Anthropic states this warning in the README for its Small Business plugin for Claude, in the anthropics/knowledge-work-plugins repository.